**The follow-up `client.messages.create` call in a thinking-with-tools loop**

In the Claude Cookbook example of extended thinking with tool use (Anthropic Python SDK, Claude Sonnet 5.5), the follow-up `client.messages.create` call delivers tool results to Claude. It repeats the initial request's model, output limit, thinking configuration, effort and tool definitions. Its `messages` argument is `full_conversation`, the whole history: the user's question, each assistant turn exactly as received, and each user turn of tool results.

```python
MODEL_NAME = "claude-sonnet-5-5"
MAX_TOKENS = 16000
EFFORT = "xhigh"

response = client.messages.create(
    model=MODEL_NAME,
    max_tokens=MAX_TOKENS,
    thinking={"type": "adaptive", "display": "summarized"},
    output_config={"effort": EFFORT},
    tools=tools,
    messages=full_conversation,
)
```